**Design note: keeping a cached Claude API tool conversation stable**

An agent that combines tool use with prompt caching on the Claude API should decide at the first request which settings stay fixed.

*Request settings.* Changes between requests to `tool_choice`, the thinking configuration or `output_config.effort` are a likely cause when every request misses the cache. For `tool_choice` there are two options: leave it unchanged, or put the `cache_control` breakpoint (the cache marker) ahead of the point of variation. The thinking configuration and effort level should stay constant for as long as the cached conversation lives.

*Tools needed later.* Adding a tool partway through, for instance at the front of the tools array, breaks the cache. Declare such a tool in the first request with `defer_loading: true`, and tool search will load it inline.

*A limit on deferral.* Not every tool can be deferred. A request in which all tools carry `defer_loading: true` fails with `At least one tool must have defer_loading=false`. Take `defer_loading` off one tool or more, and never put it on the tool search tool.

*Thinking blocks.* On a model with preserved thinking, editing earlier content can also cause an error. Returning a thinking block after altering the system prompt, the tools or a message that precedes the block gives `The block is bound to a different conversation`. The design therefore appends updates and leaves sent content as it was. If the error occurs anyway, dropping the invalid thinking blocks lets the conversation continue.